**I thought Claude Code cloud sessions were impossible without GitHub. Is an account always required?**

Not always. A cloud session, which by default runs commands and file edits in an Anthropic-managed virtual machine, has two requirements:

- **Subscription**: you need a Claude subscription.
- **GitHub**: you need a connected GitHub account in order to work in a GitHub repository.

The GitHub requirement has an exception. If you launch the session from the Claude Code CLI with the `--cloud` flag, and Claude Code bundles and uploads your local repository, no GitHub account is needed. The Claude subscription is still required in that case.